Two brothers who run a logistics firm are setting up their Claude Team organization and argue over who should hold the top position in the account. Each wants it, and their IT contractor worries about what happens if the holder leaves the company.

They cannot share it. A Claude Team or Enterprise organization can have only one Primary Owner, the role that alone can request data exports and Primary Ownership transfers. The contractor's worry has an answer, though: the Primary Owner can be a service account that isn't tied to an individual user. The firm can give the role to such an account and make both brothers Owners, who can handle billing and modify roles. One cost needs counting: the Primary Owner seat uses one of the plan's licenses, so the firm should include it when working out how many seats it needs.